**Checking for work without waiting**

A game studio runs level-testing agents on Claude Managed Agents (beta), and their tools execute in a self-hosted sandbox environment on the studio's build servers. A Go service looks for waiting sessions, and the developer wants each check to come back immediately. She has been setting a one-millisecond wait as an approximation.

The work poller, the SDK helper that polls the work queue and gives you each claimed session, supports a true non-blocking check. By default each poll is a 999ms long-poll, controlled by the blocking option. Passing a null value for that option removes the wait. The spelling depends on the SDK language:

| SDK | Option | Non-blocking value |
| --- | --- | --- |
| Python | `block_ms` | `None` |
| TypeScript | `blockMs` | `null` |
| Go | `BlockMs` | `param.Null[int64]()` |

For the studio's service, that means setting `BlockMs` to `param.Null[int64]()` on the poller from `environments.NewWorkPoller()`.